Close Day 5 (T+5) ends the month-end checklist in the `close-management` skill of Anthropic's finance plugin. Any final adjustments from management review are posted, and the financial statements are finalized, which the checklist calls the hard close. The period is locked in the ERP or general ledger (GL) system. The financial reporting package is distributed to stakeholders, forecasts and projections are updated based on actual results, and a close retrospective is held to identify process improvements.